**The `livestream` path in the Zoom Video SDK API**

`/videosdk/sessions/{sessionId}/livestream` handles a session's live stream in the Zoom Video SDK API. GET on it returns the live stream details, and PATCH updates the live stream. A nested `status` path, also called with PATCH, updates the livestream status. The partner-built Zoom plugin's endpoint inventory places all three under the Sessions tag.

```
GET   /videosdk/sessions/{sessionId}/livestream
PATCH /videosdk/sessions/{sessionId}/livestream
PATCH /videosdk/sessions/{sessionId}/livestream/status
```